HubSpot, when it is connected, takes a specific role in the social-content-engine skill of Anthropic's Small Business plugin. Its staged queue is the system of record for anything that has already been scheduled. The skill's content calendar, kept as `content-calendar.md` in the working folder, then covers everything that is still in draft. This division of responsibility applies only on the condition that HubSpot is connected.